# Runbook: moving a Claude Managed Agents webhook to a new URL

Use this procedure when the server that receives Claude Managed Agents webhooks changes address. Webhooks are in beta on the Claude API and Claude Platform on AWS (beta header `managed-agents-2026-04-01`).

## Why a redirect doesn't work

Anthropic never follows redirects for webhook deliveries. The first `3xx` response sets the endpoint to `disabled`, without a retry, and its `disabled_reason` reads `auto-disabled: endpoint URL returned a redirect (3xx)`. A move is done by replacing the endpoint.

## Check the new address

- It uses HTTPS on port 443.
- Its hostname is publicly resolvable.
- It resolves to a public IP address. If it resolves to a non-public one when Anthropic connects, the endpoint is disabled immediately with `auto-disabled: endpoint URL resolved to an invalid address`.

## Replace the endpoint

1. Go to the Webhooks page in the Claude Console: `platform.claude.com/settings/webhooks?workspace=default`.
2. In the workspace picker, select the workspace that holds the old endpoint. Each endpoint belongs to one workspace.
3. Add an endpoint with the new URL and the same event types as the old one.
4. Copy the signing secret right away. It is a 32-byte value prefixed with `whsec_`, generated at creation and never shown again, so put it in secure storage.
5. Delete the old endpoint.
6. Update `ANTHROPIC_WEBHOOK_SIGNING_KEY` to the new secret. The replacement has its own secret, separate from the old endpoint's.

In the Python SDK the client picks up the secret from the environment and uses it to verify deliveries:

```python
import anthropic

client = anthropic.Anthropic()  # reads ANTHROPIC_WEBHOOK_SIGNING_KEY from env
```